If a function exposed to Claude can delete database rows, move money or send mail, consider who decides when it runs. Two safeguards apply to tools like these on the Claude API: validate their inputs, and require human approval before a destructive operation goes ahead. The safeguards matter because one common way of running tools executes your functions automatically each time Claude requests them. That mechanism is the SDK tool runner (beta); for approval, use a manual loop, or add the gate that your SDK's runner supports.